Claude Cowork, the Claude desktop app mode for delegating work to Claude, keeps the user in control in three ways. Claude shows its plan before it starts. By default, it asks before taking actions that matter, such as sending, deleting or sharing. The user can also steer the work at any point along the way.